**Q: How do I check that my agent handles the Agent SDK workshop's account-intelligence breakout properly?**

Run `./workshop breakout account-intelligence` in Anthropic's Agent SDK workshop (anthropics/agent-sdk-workshop) and try five validation cases:

- A-2201, the default task, with the starting prompt should flag the risk from its departing executive sponsor.
- A-2201 with the prompt stripped to "summarize the account" should demonstrate the miss.
- A-3340 (Azurite Clinical Networks) is an obvious at-risk case and should be easy.
- A-1908 (Glasswick Content Works) should surface the expansion opportunity from interaction INT-0876.
- "Review all four accounts, which needs attention first?" should rank A-2201 as the highest priority despite its strong metrics.